Static type checking and code intelligence for Python in Claude Code come from a language server plugin built around Pyright. Static type checking means examining the types in a program without running it. Anyone looking for this plugin will find it among Anthropic's own plugins on GitHub, in the `anthropics/claude-plugins-official` repository, at the path `plugins/pyright-lsp`. Its name is pyright-lsp, and its README describes it as a "Python language server (Pyright) for Claude Code".